Debugging an MCP server, a hook or a long shell command in Claude Code is easier with complete tool input and output on screen instead of truncated summaries. Turn on **Verbose output** in `/config`, or set the `verbose` key to `true` in a user, project, local or managed settings file; the default is `false`. If summaries persist, check for a `viewMode` value or a sticky `/focus` selection, since either one beats this key in every session. Where no settings file defines the key, Claude Code honors a value that an older version left in `~/.claude.json`.

```json
{
  "verbose": true
}
```